**The `for await` loop over `query()` with streaming input (TypeScript Agent SDK)**

The `for await` loop over `query()` reads everything Claude sends back in a TypeScript Claude Agent SDK session. With streaming input, where `prompt` is an async generator of user messages, the loop yields each response's messages in order. Every response closes with a result message. The loop itself ends after the last response's result message, once your generator has returned. Here `messages()` is that generator:

```typescript
let responses = 0;
for await (const message of query({ prompt: messages() })) {
  if (message.type === "result") {
    responses += 1;
    console.log(`Response ${responses} finished: ${message.subtype}`);
  }
}
```